A `user.define_outcome` event inside `initial_events` gives a Claude Managed Agents (beta) session its outcome at the moment of creation. `initial_events` is the list of events sent with the create request. The event is accepted under the same conditions that apply when sending it to an existing session. It must include a `rubric`, and the list may hold only one such event. Breaking either rule makes the create request fail with status 400.